**Worked example: an unexpected hospitalization under Anthropic's clinical trial protocol skill**

Suppose a drug trial follows a protocol drafted with the clinical trial protocol skill from Anthropic's life-sciences repository. A participant is hospitalized, unplanned, for an event that the reference documents do not list, and the investigator rates the relationship Probable. Hospitalization makes it a serious adverse event (SAE). Being serious, unexpected and related, it is also a Suspected Unexpected Serious Adverse Reaction (SUSAR).

**Sponsor.** Within 24 hours of learning that SAE criteria are met, the site phones or emails the sponsor's safety contact. A preliminary report is acceptable, and the complete SAE form is due within 24-48 hours.

**The form.** It identifies the participant by study ID, initials, age and sex. It states the event term, start/stop dates and outcome, the seriousness criterion (hospitalization), the CTCAE severity grade, the relationship (Probable) and the expectedness (unexpected). It also records action taken with the intervention, concomitant medications and procedures, and the investigator's narrative of the clinical course.

**IRB.** Unexpected related SAEs are reportable, as are deaths and protocol deviations involving increased risk. The report goes through the IRB portal or email on the IRB's schedule, typically within 5-10 calendar days. The event also appears in the SAE summary for annual continuing review.

**Participants.** A SUSAR at this or any other site triggers notification. The investigator supplies a written summary, takes questions and documents the notice. If a new risk is identified, the consent form is amended and sent for IRB approval, and enrolled participants are re-consented. Anyone may withdraw.

**Closure.** The site sends updates as information arrives and a final report once the SAE resolves or stabilizes.